**Choosing when Claude Code defers MCP tools**

By default, Claude Code defers MCP (Model Context Protocol) tools through tool search, although some cases keep tool search off. A user may prefer that tool search start only when the tool definitions take up a given share of the context window, or that every tool load at the start. Both choices are made with `ENABLE_TOOL_SEARCH`. The value `auto` uses a 10% threshold, `auto:N` substitutes another percentage, `false` loads everything upfront, and `true` matches the unset behavior. This example sets a 5% threshold:

```bash
export ENABLE_TOOL_SEARCH="auto:5"
claude
```